**The 16 tag key limit in Update Project Tags**

Update Project Tags, part of Claude's beta Admin API for eligible Claude Enterprise organizations, enforces a limit of 16: a project can have values for at most 16 tag keys, and archived keys count toward that number. The check applies to the result of the request. A single call can therefore remove one tag and add another, as long as the project ends with values for no more than 16 keys.